An engineer at a hotel chain is writing the deployment checklist for linking Claude to an internal room-inventory service. The team has decided to create its own certificate authority (CA), and he needs to know which credentials to request and who registers the CA.

For MCP tunnels in Claude Enterprise, using your own certificates moves CA registration to a person. An Owner, meaning someone with the Owner or Primary Owner role, adds the CA in claude.ai. Because the Owner handles that step, the tunnel stack (the tunnel software he deploys) needs no setup token and no access to `api.anthropic.com`. It still needs a connect token.

His checklist therefore has three items: the team creates the CA, an Owner adds it in claude.ai, and the stack is given a connect token. A setup token request and a network rule for `api.anthropic.com` can both come off the list.